**Q: In the Anthropic Terraform provider, how can I tell where a Slack channel's Claude Tag setting is actually coming from? Does each setting report that differently?**

The `anthropic_beta_claude_tag_slack_channel` resource, which represents a Slack channel set up for Claude Tag, has a read-only `sources` attribute for this. `sources.enabled`, `sources.environment_id` and `sources.guest_policy` each report the settings level that the matching setting comes from, and all three have the same shape. Each has these six read-only nested levels:

- `default`
- `slack_channel`
- `slack_default`
- `slack_grid_channel`
- `slack_parent_channel`
- `slack_workspace`

Once you know the layout of `sources.enabled`, you also know the layout of the other two. None of these levels can be set in configuration, since they are read-only. The provider is in public beta, so breaking changes may require updates to your configuration.